**Count the models before trusting the total**

How many models served the turn determines which field holds complete usage figures. With one model, the turn's total across its automatically resumed requests is in `usage`. With several, that field reflects just the final model, so a complete account has to come from `usage.iterations`, which covers every one of them. This applies to turns that the Claude SDK resumes automatically with the Resumable Messages beta enabled.